Fast rollout is the reason one macOS design for Zoom's Meeting SDK uses a default UI embed. Support analytics is the reason the same design keeps logs of meeting lifecycle and quality stats, and host controls based on policy complete it. The Zoom plugin for Claude, a partner-built plugin in anthropics/knowledge-work-plugins on GitHub, labels this combination Scenario 1, the enterprise desktop collaboration app, in its macOS high-level scenarios file.